A warehouse analyst tints the header row of an inventory table light blue in his script, opens the result in Word, and finds the cells solid black. The resume-generator demo's `docx-js.md` tutorial (anthropics/claude-agent-sdk-demos) names the cause: in the `docx` JavaScript library, `ShadingType.SOLID` produces a black background. Its rule is to always use `ShadingType.CLEAR` for table cell shading and never `ShadingType.SOLID`.

The fix goes in the `shading` property of each `TableCell`, with the color in `fill`:

```javascript
new TableCell({
  width: { size: 4680, type: WidthType.DXA },
  shading: { fill: "D5E8F0", type: ShadingType.CLEAR },
  children: [new Paragraph({ children: [new TextRun({ text: "Header", bold: true, size: 22 })] })]
})
```

He changes the `type` on every shaded cell and keeps his `fill` value as it was.